After switching from Claude Opus 4.6 to Claude Opus 4.7, the maintainer of a home-server backup assistant rechecks its fixed cost per request. The assistant lets Claude run terminal commands, and she needs to know what that ability adds before any command runs.

The bash tool's definition adds input tokens to a Claude API request: 244 on Claude 4.6 and earlier models, and 325 on Claude 4.7 and later models and Claude Mythos Preview. That amount is separate from the tool use system prompt, a special prompt the API includes whenever any tool is present, whose size varies by model.

With `tool_choice` set to `auto`, that prompt is 497 tokens on Opus 4.6 and 675 on Opus 4.7. Adding the bash definition gives 741 tokens before the switch (497 + 244) and 1,000 after it (675 + 325).